**Q: Standard/Premium seats are being retired on our Claude Enterprise org. Do we need new Compliance API keys?**

No. Compliance API access continues through the migration to the single usage-based Claude Enterprise seat, and every existing key keeps functioning afterward, so you don't need replacements because of the seat change. Anthropic performs the conversion manually inside the same organization, which keeps its organization ID and UUID, and no new org is created. The items that do call for admin attention are elsewhere: review spend limits before the migration, then check SCIM group mappings (if you use SCIM with group mappings enabled) and seat counts once the seats have flipped.